**Comparison: Claude models for clicking tasks in computer use**

In computer use, a model reads a screenshot and returns coordinates to click. Anthropic's guide "Best practices for computer and browser use with Claude", dated May 13, 2026, compares four models on that job. The precision findings come from Anthropic's internal testing.

| Model | What Anthropic reports | When Anthropic suggests it |
|---|---|---|
| Claude Sonnet 4.6 | Tends to be more mechanically precise than Opus 4.6, with better spatial accuracy and fewer near misses | The starting point for most tasks, as the best balance of clicking accuracy, reasoning and cost |
| Claude Opus 4.6 | Stronger reasoning than Sonnet 4.6, but less robust when images need heavy downscaling | No specific case is named |
| Claude Opus 4.7 | Clicking precision roughly on par with Sonnet 4.6, and a budget of up to 3.75 MP per image | Stronger reasoning, particularly with high-resolution images |
| Claude Haiku 4.5 | An excellent option for speed-sensitive work | Latency is the priority |

Display resolution affects the choice. A 16px checkbox captured at 3840x2160 shrinks to roughly 5px at 1280x720, so 4K+ screenshots compressed to 720p lose significant detail. Opus 4.7's higher limit means less downscaling is needed in the first place, and Anthropic calls it a strong choice for Opus-level reasoning paired with strong click accuracy. Developers who stay on 4.6 models can capture at a lower DPI, enlarge UI elements with display scaling, or screenshot only the relevant part of the screen.

The models can also be combined. Anthropic says advanced workflows may still benefit from an orchestrator + sub-agent pattern, in which a reasoning model handles planning and decisions while Sonnet or Haiku performs the mechanical clicking steps.